# Briefing: Two Broken Tools in the Long-Horizon Coding Agent Demo

The GitHub repository anthropics/riv2025-long-horizon-coding-agent-demo holds an autonomous agent system that builds full-stack applications from GitHub issues, using AWS Bedrock AgentCore and the Claude Agent SDK. It was built for the AWS re:Invent 2025 demo and is now archived and no longer maintained. Its file LEARNINGS.md records the issues met and lessons learned when the project was deployed from scratch to a new AWS account and GitHub repository. Account numbers, resource IDs and repo names appear as placeholders such as `<ACCOUNT_ID>` and `<REGION>`, so that the file can serve as a checklist for anyone forking the project. Its first two entries concern local tooling.

**The `agentcore` command.** According to LEARNINGS.md, `pip install bedrock-agentcore` installed the SDK package and registered an `agentcore` CLI entrypoint aimed at `bedrock_agentcore.cli`, a module that did not exist:

```
ModuleNotFoundError: No module named 'bedrock_agentcore.cli'
```

The workaround is to manage AgentCore runtimes with the AWS CLI directly:

```bash
aws bedrock-agentcore-control create-agent-runtime ...
aws bedrock-agentcore-control update-agent-runtime ...
aws bedrock-agentcore-control get-agent-runtime ...
```

Only ad-hoc commands are affected, because Makefile targets such as `make deploy-infra` and `make update-runtime-env` already call the AWS CLI.

**The npm lock file.** The checked-in `infrastructure/package-lock.json` carried `resolved` URLs that pointed at an internal npm registry. As a result, `npm install` failed with HTTP 401. Adding `--registry https://registry.npmjs.org` did not help, since the lock file's `resolved` fields take precedence. Deleting the file and regenerating it against the public registry fixes the install:

```bash
rm infrastructure/package-lock.json
cd infrastructure && npm install
```